**Why a background eval can stop at 30 minutes**

When an eval launched in the background is stopped after 30 minutes, the likely cause is a missing time limit on the launch call. A `Bash` command started with `run_in_background: true` may be ended at that point if no limit was given. Eval runs in the `/claude-api hillclimb` loop for Claude-powered apps can take hours, so the call needs a limit sized to the run, normally no higher than 7200000 ms. The setting that supplies it is `timeout`.